An architecture studio's developer is adding an "attachments" tab to a viewer for past Cowork conversations, hoping to show the floor-plan images and written specifications that Claude worked with.

The Compliance API for Claude Enterprise can fill only part of that tab. Session transcripts reveal file contents solely through the tool calls recorded in them, and solely as text. A text specification that passed through a tool call can be displayed. An image cannot, and the two session families treat it differently: a local session (on the user's machine) shows a placeholder where the non-text content was, whereas a remote session (in the cloud) leaves it out. For cloud Cowork runs, an empty tab does not prove that no image was involved.

OpenTelemetry logging records file paths. Claude Code, specifically, can also capture file contents there through an optional setting with a size cap.